Until recently, each scientist in Emil's genomics group kept a personal list of hosts that the standalone Claude Science desktop app could reach. One of them now says the list seems out of her hands. Emil, who supports the group's software, checks whether control moved to the organization. The Claude Compliance API records that switch. In the feed from `GET /v1/compliance/activities`, a `ClaudeOrganizationSettingsUpdated` activity carries an `updates` array, and the type `claude_science_managed_network_allowlist_enabled` marks a change to the setting that puts the app's network allowlist under the organization's management, instead of each member managing their own.

```json
{"type": "claude_science_managed_network_allowlist_enabled", "previous_value": false, "current_value": true}
```

Both values are booleans or null. Changes to the hostnames on the organization's list appear under a different type, `claude_science_network_allowlist_changed`.